**Q: Surely deleting a session frees its disk faster than archiving it? Docker Compose, self-hosted Claude Managed Agents.**

A: The timings run the other way. The stack removes an archived session's volume, with every file in it, within about 1 hour, and a deleted session's volume within about 2 hours.

Two other cases follow a longer clock of 7 days after the session's last turn. One is a session that is idle with no tool call waiting. The other is a session that ended by a failure, and that 7-day period applies even if you archive the failed session. These timings are specific to Docker Compose. Also note that deleting a session loses any changes to memory stores that its sandbox hasn't saved, while archiving it first gives the sandbox time to save them.